**Where do I set automatic deletion for Claude Tag's Slack sessions? Which plan do I need?**

Open [**Organization settings > Data and privacy**](https://claude.ai/admin-settings/data-privacy-controls) and look in the **Data retention** section for **Retention period for Claude Tag sessions**. Your organization needs the Enterprise plan to use it.

This is Claude Tag's own retention setting, separate from the other retention periods listed in that section, so a period you've chosen elsewhere on the page doesn't set this one. Its reach is narrow as well. The only things it can delete are Claude Tag sessions, meaning Claude's work in a Slack thread, channel, or direct message, and the sessions that those sessions start.